`x-ratelimit-limit-tokens`, the OpenAI header for the token limit, is absent from responses of the Claude API's OpenAI SDK compatibility layer, the feature through which an official OpenAI SDK calls Claude models. Its replacement is `x-ratelimit-tokens`, which holds the token limit. The change matters to code that inspects headers directly. The related headers `x-ratelimit-remaining-tokens` and `x-ratelimit-reset-tokens` keep their OpenAI names and are fully supported.